**I heard Claude Haiku 4.5 "keeps only the turn in progress." That sounds like it forgets my earlier tool calls and answers too. Do I have to re-inject them?**

There's no need, because that phrase describes thinking blocks only, the blocks that hold Claude's reasoning. When a user message that isn't a tool result causes Claude Haiku 4.5 to strip earlier thinking, the Claude API leaves the rest of the request in place. The assistant's `tool_use` and text blocks stay, and so do the user's `tool_result` and text blocks. Your prompt cache breakpoints also remain where you put them. An assistant message sent as `[thinking 1] [tool_use]` is processed as `[tool_use]`, and one sent as `[thinking 2] [text]` becomes `[text]`.